`"thinking.type.enabled" is not supported for this model. Use "thinking.type.adaptive" and "output_config.effort" to control thinking behavior.` This is the 400 error that Claude Sonnet 5.6 returns when a Messages API request includes a thinking budget, written `thinking: {"type": "enabled", "budget_tokens": N}`. The repair is to remove the budget and send adaptive thinking, in which the model determines when and how much to think, together with an effort level:

```json
"thinking": { "type": "adaptive" },
"output_config": { "effort": "medium" }
```